**Evaluating legal summaries written by Claude**

Judging the quality of a summary is notoriously challenging. Many natural language processing tasks come with clear-cut, objective metrics, and summary evaluation often has none. The process can be highly subjective, because one reader values aspects of a summary that another reader ignores. Establishing success criteria, meaning the qualities against which output will be assessed, is one of the steps to take before building legal summarization with Claude.

Six criteria are worth considering: factual correctness, legal precision, conciseness, consistency, readability, and bias and fairness.

The first two concern accuracy. Factual correctness asks whether the summary accurately represents the facts, legal concepts and key points in the document. Legal precision is about terms and references: terminology and mentions of statutes, case law or regulations must be correct and aligned with legal standards.

Conciseness and consistency concern length and shape. A concise summary boils the legal document down to its essential points while keeping the important details. Consistency applies when several documents are summarized, and it requires the model to hold the same structure and approach from one summary to the next.

The remaining pair concerns the reader and the parties. Readability calls for clear text that is easy to understand, and for an audience of people who are not legal experts it rules out legal jargon that could confuse them. Bias and fairness requires that the legal arguments and positions be depicted fairly and without bias.